**Lab exercise: two terminal requests that show Claude Opus 5.6 a picture**

You will use `ant messages create`, the `ant` CLI command for the Claude Messages API, with the request written in YAML. Claude accepts images next to text, and an image's `source` can be of type `url` or `base64`.

*Part 1: a hosted image.* Give the address in a `url` source and add the question as a `text` block in the same `user` message.

```bash
ant messages create <<'YAML'
model: claude-opus-5-6
max_tokens: 1024
messages:
  - role: user
    content:
      - type: image
        source:
          type: url
          url: https://platform.claude.com/docs/images/vision-example.jpg
      - type: text
        text: What is in the above image?
YAML
```

*Part 2: a file on disk.* Download the same picture first:

```bash
curl -sSo vision-example.jpg \
  https://platform.claude.com/docs/images/vision-example.jpg
```

Rerun the Part 1 command with this `source` swapped in:

```yaml
source:
  type: base64
  media_type: image/jpeg
  data: "@./vision-example.jpg"
```

*Check your understanding.*

1. Why was there no encoding step in Part 2? The `@` prefix makes the `ant` CLI encode a binary file as base64 automatically.
2. Which field appears in Part 2 but not in Part 1? `media_type` accompanies the `base64` source, along with `data`, while the `url` source lists only its type and address.
3. Which values can `media_type` take? The API supports `image/jpeg`, `image/png`, `image/gif` and `image/webp`, so a PNG file would be sent as `image/png`.